# Worked example: a service-account connector for Google Drive in Claude Tag

An admin wants Claude Tag to read Google Drive using a GCP service-account key and the `drive.readonly` scope.

The admin first settles the reach. No credential has yet been added for this service from the **Claude's connectors** tab, and a first credential is on in every workspace and channel as soon as it is saved. Had narrower reach been wanted, the time to look into where a new connector applies would be before saving.

Next, the admin opens **Organization settings > Claude Tag > Claude's connectors**, clicks **Add**, selects **Custom connector**, and completes the form.

| Field | Entry |
| :- | :- |
| Name | `Google Workspace` |
| Credential type | **GCP access token (with Service Account Key)** |
| GCP service account key (JSON) | The JSON key file from Google Cloud Console |
| Scopes (optional) | `https://www.googleapis.com/auth/drive.readonly` |
| Subject (optional) | `claude@yourcompany.example.com` |
| Allowed websites | `*.googleapis.com` |

**Scopes** names the Google API scopes to request; a blank field would make the connector request `https://www.googleapis.com/auth/cloud-platform`. **Subject** is the user email to impersonate through domain-wide delegation, and it is filled in because Drive is Workspace data, as are Calendar, Gmail, and Docs.

The wildcard `*.googleapis.com` includes Cloud Storage, so signed URLs and downloads of large Go modules can fail in channels where the connector is on. If Claude has no need for Cloud Storage through this connector, the admin lists the required Google API hosts in place of the wildcard.

Workspace data also requires domain-wide delegation for the service account in the Google Admin console. The delegation entry has to list every scope from **Scopes**, here the `drive.readonly` URL, or the `cloud-platform` scope when **Scopes** is empty. Clicking **Connect** saves the connector.